**Q: I maintain our team's copy of the product-legal plugin from claude-for-legal. If I fix one entry in the currency watch, I should change the date at the top too, right? And how do launch reviews point back to the file?**

Yes. The file, `references/currency-watch.md`, says that whoever updates any entry should also update the last-verified date at the top, which is the date skills check to decide whether the list has gone stale. As for launch reviews, the file directs that whenever a review cites a rule, an effective date or an enforcement posture, it should add this note: "This area moves — verify at [source]. See `references/currency-watch.md`." The file also asks to be updated when someone notices drift.